**Q: I work in R&D, and my colleagues keep pushing back on AI tools. My guess is that Anthropic treats that kind of skepticism as simple resistance to change and blames it for slow adoption. True?**

That guess is mistaken. Anthropic's Enterprise AI Transformation Guide for Life Sciences says that scientists "rightly question whether AI can meet the rigor their work requires," which treats the doubt as legitimate. The guide does count that questioning among the reasons life sciences companies want AI more than they feel ready for it, but it is one reason among several. Another is data, which the guide describes as fragmented across discovery, development, and regulatory functions. High stakes and demanding compliance frameworks are also on its list.